Ingrid's platform team reaches Claude through Claude Platform on AWS and works with AWS credentials. A colleague handed her a command for removing a skill revision that points at `api.anthropic.com` with a bearer key, and it does not match her setup.

On Claude Platform on AWS, the Delete Skill Version call (beta API reference) goes to a regional host, is signed with AWS Signature Version 4 (SigV4), and names the workspace in a header:

```bash
curl https://aws-external-anthropic.$AWS_REGION.api.aws/v1/skills/$SKILL_ID/versions/$VERSION \
    -X DELETE \
    -H 'anthropic-version: 2026-10-21' \
    --aws-sigv4 "aws:amz:$AWS_REGION:aws-external-anthropic" \
    --user "$AWS_ACCESS_KEY_ID:$AWS_SECRET_ACCESS_KEY" \
    -H "x-amz-security-token: $AWS_SESSION_TOKEN" \
    -H "anthropic-workspace-id: $ANTHROPIC_AWS_WORKSPACE_ID"
```

The region appears twice, in the host name and in the `--aws-sigv4` value. The access key and secret go in `--user`, the session token in `x-amz-security-token`, and the workspace ID in `anthropic-workspace-id`.